**Q: We reach Foundry through a proxy. On self-hosted Claude Managed Agents, do I set the resource name plus the proxy URL?**

Set just one of them. The `foundry` provider takes either `inference.foundry.resource` or `inference.foundry.base_url`, not both.

`inference.foundry.resource` (`CMA_INFERENCE__FOUNDRY__RESOURCE`) holds the name of the Foundry resource, and calls go by default to `https://<resource>.services.ai.azure.com/anthropic`. To reach the resource at another address, as in your proxy case, use `inference.foundry.base_url` (`CMA_INFERENCE__FOUNDRY__BASE_URL`) instead. That URL ends in `/anthropic`. With a placeholder host:

```yaml
inference:
  provider: foundry
  foundry:
    base_url: "https://<proxy host>/anthropic"
```

Leave `inference.foundry.resource` out of this configuration.